An unfamiliar channel in the Claude Tag API's channel list may trace back to someone saving an allowed setting on it, which can set the channel up. One group of allowed settings is those that the API (beta, for Claude Enterprise organizations only) doesn't manage. Organization owners can change these, as can other people who can save them on a channel. Claude Tag read-only mode, which refuses some manual changes in claude.ai and Slack, leaves these settings open.